**Q: How is on-demand tool loading usually structured in an MCP host? And does the structure change if I use embeddings?**

One common implementation of progressive discovery for Model Context Protocol (MCP) hosts has three layers:

1. **Catalog:** the model searches the available capabilities through a small set of meta-tools, such as `search_tools`.
2. **Inspect:** the model fetches the full definition of the candidate tool only.
3. **Execute:** the model calls the tool with full knowledge of its interface, having loaded only the definitions it needed.

The structure stays the same with embeddings. The catalog, inspect, execute principle applies regardless of the retrieval mechanism. Other discovery strategies, such as embeddings or subagents (a secondary model that selects tools), substitute a different retrieval mechanism in the catalog layer.